The designer of a recipe and nutrition app asks for a cleaner answer screen with no source links. The app has two views: a chat that shows Claude's web-backed answer as returned, and a weekly newsletter that blends those answers with staff writing.

Both views rely on the web search tool on the Claude Messages API, and the display rule differs between them. When API output goes directly in front of end users, citations to the original source must be included, so the chat view keeps its links. Each citation, of type `web_search_result_location`, provides a `url`, a `title` and `cited_text` to render.

The newsletter counts as modified output, since it reprocesses answers and combines them with the company's own material before readers see them. In that case the developer displays citations as appropriate, based on consultation with the company's legal team.